**Anthropic's EFS service accounts on Google Cloud**

The `anthropic-efs-*` service accounts are the seven Anthropic accounts that you allow for customer-owned storage on Google Cloud in Enterprise Frontier Safeguards (EFS), a beta Claude Platform feature. Allowing them is required if domain-restricted sharing, which limits IAM grants to your organization's members, is on.

```text
anthropic-efs-ingest@anthropic-storage-us.iam.gserviceaccount.com
anthropic-efs-read@anthropic-storage-us.iam.gserviceaccount.com
anthropic-efs-maintenance@anthropic-storage-us.iam.gserviceaccount.com
anthropic-efs-media-erasure@anthropic-storage-us.iam.gserviceaccount.com
anthropic-efs-verify@anthropic-storage-us.iam.gserviceaccount.com
anthropic-efs-transcripts@anthropic-storage-us.iam.gserviceaccount.com
anthropic-efs-review@anthropic-storage-us.iam.gserviceaccount.com
```

With these permitted, along with your project's own Cloud Storage service agent, the Terraform setup file can make its grants.